After a customer record changed unexpectedly, Tomasz needs to see what Claude Code actually sent to the company's CRM connector, which is an MCP server.

The event to read is `tool_result` in Claude Code's OpenTelemetry logs. When the logs exporter is enabled and `OTEL_LOG_TOOL_DETAILS=1` is set, it records MCP tool calls that ran without being interrupted. Each one carries `tool_name` and `mcp_server_scope`, plus two payloads. The `tool_parameters` payload holds `mcp_server_name` and `mcp_tool_name`, which tell Tomasz which server and which of its tools were used. The `tool_input` payload holds the call arguments, which show what was passed.

The event covers only calls that ran uninterrupted, and the argument content is omitted for sessions where `OTEL_LOG_TOOL_DETAILS` wasn't set.